**Timeline: when each choice is made while provisioning Claude in Microsoft Foundry**

Provisioning happens on two levels, in a fixed order. The Foundry resource comes first and contains security and billing configuration. Deployments come second: each is a Claude model instance called through the API, and a resource holds one or more of them. A model is not available for API calls until it has been deployed.

**At resource time.** Pick an Azure region in which the model you want is available. An existing resource can be selected, a new one created, or a Foundry project created, which makes a resource on your behalf. Write down the resource name, because it replaces `{resource}` in `https://{resource}.services.ai.azure.com/anthropic/v1/*`. If network access must be limited, the resource can be added to an Azure Virtual Network.

**At the first Claude deployment.** The Azure Marketplace terms appear for review. Selecting an industry and then Agree and Proceed accepts them and subscribes to the Marketplace offer.

**At every deployment (new Foundry portal).** The model card's Deploy button offers Default settings or Custom settings. Default settings yields Hosted on Azure for any model that is available in both hosting options, the other option being Hosted on Anthropic. Custom settings lets you expand Model version settings and select, from the Model version dropdown, the version labeled with your preferred hosting. The deployment name is also set here.

**Afterward.** The deployment name is permanent. When a second configuration or a separate rate limit is needed, create another deployment of the same model under a different name.